At a trade show, staff from a scheduling-software company type quick notes about each booth visitor. A Python script sends the notes to Claude, trims stray text from the reply with regular expressions, and hopes the remainder loads as JSON.

JSON outputs, a structured outputs feature that makes Claude's response follow a schema, replace that cleanup. In the Anthropic Python SDK, the recommended method is `client.messages.parse()`. Define a Pydantic class, hand it over as `output_format`, and read `response.parsed_output`:

```python
from pydantic import BaseModel
# ...

class ContactInfo(BaseModel):
    name: str
    email: str
    plan_interest: str
    demo_requested: bool

client = Anthropic()

response = client.messages.parse(
    model="claude-opus-5-6",
    max_tokens=1024,
    messages=[{"role": "user", "content": "Extract the key information: " + note}],
    output_format=ContactInfo,
)
print(response.parsed_output)
```

Here `note` is the visitor note as a string. In rare cases a response might not match the schema.